**Decision guide: Meeting SDK or REST link, Client View or Component View**

The `build-zoom-meeting-sdk-app` skill in the partner-built Zoom plugin (repository anthropics/knowledge-work-plugins) settles two choices for a developer who wants Zoom meetings in a product.

*First choice: does the meeting belong inside the app's own interface?*

If the user asks to embed or join meetings inside their app UI, the skill's "Hard Routing Guardrail" tells Claude to route to a Meeting SDK implementation. The Meeting SDK, in the skill's description, embeds the full Zoom meeting experience into web, mobile, desktop and headless integrations.

A REST-only meeting link flow is the alternative, and the guardrail says not to switch to it unless the user explicitly asks for one of two things: meeting resource management, or browser `join_url` links. The two paths are not interchangeable. Joining through the Meeting SDK takes an SDK signature plus an SDK join call, and the `join_url` from the REST API is not a Meeting SDK join payload.

*Second choice, on the web: should Zoom fill the page or be embedded in it?*

According to the skill, the two web distributions have different APIs.

- For a full-page meeting, called Client View, load the CDN build (`zoom-meeting-{ver}.min.js`). It exposes the global object `ZoomMtg`, and its API uses callbacks.
- For an embeddable meeting, called Component View, install the npm package `@zoom/meetingsdk`. It exposes `ZoomMtgEmbedded`, and its API uses promises.

Under these rules, a developer who asks for a meeting embedded in part of their web app is directed to the Meeting SDK rather than a `join_url` link, and to the npm package rather than the CDN build.